**Allowing or denying access to one Claude Platform on AWS workspace**

An administrator who wants some principals to reach a workspace and others to be refused writes AWS IAM policies, since the workspace is the main resource IAM acts on in Claude Platform on AWS. Suppose requests send `wrkspc_01AbCdEf23GhIj` in the `anthropic-workspace-id` header, and the workspace is in `us-west-2` under account `123456789012`. The policy names it by reusing that ID in this string, the workspace ARN:

```text
arn:aws:aws-external-anthropic:us-west-2:123456789012:workspace/wrkspc_01AbCdEf23GhIj
```